**`escalation_rules` in a PagerDuty escalation policy**

`escalation_rules` is the ordered list of paging steps inside a PagerDuty escalation policy. According to the endpoint reference in the pagerduty-api skill of Anthropic's claude-tag-plugins repository, the rules are evaluated in order. Every entry in a rule's `targets` is notified simultaneously. Once `escalation_delay_in_minutes` has passed, the next rule fires, provided the incident is still unacknowledged. A single rule has this shape, in shorthand where bare names stand for fields to fill in:

```
{"escalation_delay_in_minutes":10,"targets":[{"id","type":"schedule_reference"|"user_reference"}]}
```